**How to sequence a Claude Cowork rollout, following Anthropic's deployment guide**

The chapter "Leveling up with Claude Cowork" in Anthropic's guide "Deploying Claude across your organization" reports a pattern that held across very different companies and teams at Anthropic. The pattern can be read as an order of operations.

1. **Connect Claude to real work.** The guide says that hooking up the systems needed to get real work done is possible on day one, so this step can come at the very start of a Claude Cowork deployment.
2. **Get one deliverable back.** At this stage the target is a single finished piece of work.
3. **Encode what worked as a skill.** A skill, in this sequence, is the form in which a successful approach gets captured after it has produced a result.
4. **Bundle and share it.** The captured work is packaged and passed on to other people.

Alongside these steps, Anthropic gives advice about champions, the people who do the early building with Claude Cowork. The recommendation has two parts, and they come in order. Champions first get room to build. The organization then provisions their work, so that everyone who arrives after them has, in the guide's words, "a leg up."

For further reading, the chapter lists "Getting started with Claude Cowork", "Customize Claude Cowork with plugins", an open-source plugin repository, and a brief titled "Claude Cowork for IT admins".